Mei is debugging a new integration by hand-writing raw messages, and she wants a first message that makes the server describe itself. She is unsure which fields belong at the top level and where her client's name goes.

In Model Context Protocol (MCP) version 2026-07-28, that message is a `DiscoverRequest`. It is a JSON-RPC request with four members: `jsonrpc: "2.0"`, an `id`, `method: "server/discover"`, and `params` of type `RequestParams`. In the specification's example, the protocol version, client identity and client capabilities sit inside `params._meta`:

```json
{
  "jsonrpc": "2.0",
  "id": "discover-1",
  "method": "server/discover",
  "params": {
    "_meta": {
      "io.modelcontextprotocol/protocolVersion": "2026-07-28",
      "io.modelcontextprotocol/clientInfo": {
        "name": "ExampleClient",
        "version": "1.0.0"
      },
      "io.modelcontextprotocol/clientCapabilities": {}
    }
  }
}
```

Mei replaces the `name` and `version` values with those of her own client.